**Q: Suppose someone gets control of the server running our Claude apps gateway. Claude Code asks developers to approve risky settings, so the damage is contained, isn't it?**

Don't count on that. A compromised gateway host is out of scope for the Claude apps gateway's threat model, because it is your infrastructure to secure. The host holds the upstream credential and distributes managed settings to every connected developer, and those settings can include hooks that run shell commands. Control over the gateway's configuration is therefore comparable to control over your MDM (mobile device management) system. The Claude Code CLI's approval dialog for shell-capable settings limits silent changes, but it doesn't replace host security.